Fatima's TypeScript agent updates recipe files for a bakery chain. She wants her approval function to review each change, but edits go through unseen, and a warning lists tool names after `canUseTool will not be invoked for:`.

That form of the `CLAUDE_SDK_CAN_USE_TOOL_SHADOWED` warning in the TypeScript Claude Agent SDK points to `allowedTools` entries that are only a tool name, such as `"Read"`. Her options contain:

```typescript
allowedTools: ["Read", "Edit"]
```

Bare names like these can approve calls before they reach `canUseTool`, her approval callback. To clear the warning, she removes each listed entry from `allowedTools`. In `default` mode, calls that need approval then reach the callback, unless another allow rule matches them, such as one in settings.json. Calls that need no rule, such as a file read inside the working directories, are still approved without it.